**I assumed ZDR and customer keys are only for direct Anthropic accounts. True on Google Cloud too?**

No, that assumption is wrong for Claude Models on Google Cloud (Anthropic managed), the offering where Anthropic runs the Claude API and Google Cloud handles access and billing. Zero data retention (ZDR) is available on request. Customer-managed encryption keys (CMEK) are available using Google Cloud KMS keys. The remaining compliance and data-handling features are the Compliance API setting in the Claude Console, the Activity Feed through the API, the Safety Cases API (beta), and HIPAA readiness. One interaction matters: an organization with a ZDR arrangement can't enable HIPAA readiness in the Console and needs a separate organization in another Google Cloud project, with its own active negotiated pricing.